# Code review: a monthly cost pull from the Claude Analytics API

The change under review pulls a month of Claude Enterprise spend grouped by the project tag `cost_code`, a reporting category that holds values like `CC-1042`. The job sends this request once and adds up the returned amounts as dollars:

```
GET /v1/organizations/analytics/cost?starting_at=...&ending_at=...&time_bucket_width=1d&group_by[]=tags.claude_project[cost_code]&limit=1000
anthropic-version: 2026-10-21
anthropic-beta: analytics-usage-cost-2026-08-24
```

**Approved: headers and bucket size.** Both headers are correct. Daily buckets (`1d`) reach up to 31 days per call, which spans a full month.

**Blocking: no paging.** One call returns at most 1000 rows. The job has to check `has_more` and continue paging while it is true, or the totals will be too low.

**Blocking: units.** Amounts arrive in cents and can include fractions of a cent, so 25050.5 means $250.505. The discount is already included and must not be subtracted again. The output should not be labeled an invoice total, because it may not match the invoice.

**Question: which work should count?** `tags.claude_project[cost_code]` counts projects only. If the organization also tags chats and sessions, group by `tags.claude_apps[cost_code]`, which covers projects, chats and sessions.

**Note: logs.** Tag filter text is part of the URL and may end up in request logs.

**Deployment.** The Analytics API must be turned on, and the key needs the `read:analytics` scope. Keys are created by the Primary Owner in Organization settings > Organization > API. This API, like the Admin API that sets tags, is in beta. Paths and names may change, so keep them somewhere easy to update.